Luis runs a quarterly script that loops over every team at his Claude Enterprise organization and clears their Claude Code configuration. It crashes partway through on a team that never had any configuration of its own.

That failure is expected behavior of the Delete RBAC Group Claude Code Managed Settings endpoint in the beta Claude Code Managed Settings API. When the RBAC Group has no Claude Code managed settings, `DELETE /v1/organizations/claude_code/managed_settings/rbac_groups/{rbac_group_id}` answers with HTTP `404` and the error code `rbac_group_managed_settings_not_found`, found in `error.details.error_code` of the response body.

Luis can have the script check for that code and move on to the next group. He should not skip every `404`, because a request lacking the `anthropic-beta: ce-claude-code-managed-settings-2026-10-06` header, or from an organization not enabled for the beta, also returns `404`.